**The `skills` key in a Claude for Microsoft 365 bootstrap response**

The `skills` key in a bootstrap endpoint's response lists the admin-provisioned skills for the Claude for Microsoft 365 add-in, and an empty value differs from an absent one. An empty `skills` array removes every admin-provisioned skill:

```json
{ "skills": [] }
```

A response with no `skills` key at all removes nothing. In that case the add-in keeps the skills that it already has.